**Old and new desktop tools in one request**

A developer maintains an assistant that fills in payroll forms on a virtual desktop. To migrate cautiously, she plans to list both the old and the new screen-control definitions in each request as a fallback. Her codebase also has a home-grown asset lookup tool that happens to be named `computer`.

Neither can sit beside the new computer use toolset on the Claude API. A `computer_toolset_20260801` entry cannot share a request with a `computer_20251124` entry, which is the earlier tool version that requires a beta header. It also cannot share a request with any other tool named `computer`.

So each request carries only one of the two versions, and her asset lookup tool needs a different name whenever the toolset is present. The restriction concerns the name `computer` itself. A custom tool may still share the name of a member action such as `screenshot`, since `toolset_name` marks computer actions.